The workspace spend limit on Claude Platform is the final spending backstop on a whole workspace, with one gap. On the Default Workspace it can miss some usage, such as Managed Agents sessions. The organization's spend limit covers that usage. A workspace spend limit caps the damage from overspending and does not lower the cost of each task.